**Q: Do `effort` and `autoCompactWindow` from a subagent definition carry over to Claude Code teammates? I run split panes some days and in-process on others.**

For an in-process teammate, the kind viewed through the agent panel, both fields carry over. Claude Code applies the definition's `effort` under the frontmatter effort rules and its `autoCompactWindow` under that field's own rules. The `autoCompactWindow` part requires Claude Code v2.1.296 or later. On your split-pane days, when each teammate has its own pane, `autoCompactWindow` is ignored. If that setting matters for a role, run the teammate in-process on v2.1.296 or newer. All of this applies to agent teams, an experimental Claude Code feature enabled with `CLAUDE_CODE_EXPERIMENTAL_AGENT_TEAMS=1`.